**What Microsoft 365 data can Claude Desktop reach on a third-party inference deployment?**

*We just rolled out Claude Desktop on third-party inference. I'm new to this: can Claude look at our email and company files at all?*

Yes. On a third-party inference deployment of Claude Desktop, Claude can read your organization's Microsoft 365 data: mail and calendar in Outlook, plus OneDrive, SharePoint, and Teams. Access runs through a connector that you register in your own Microsoft Entra tenant. You pick between two kinds. The remote connector is a service that Anthropic hosts, and the local connector ships inside the desktop app itself. They differ in data path, setup work, and supported content, so compare them before registering anything.